**When a complicated argument needs a close read**

Samuel, a product manager interviewing for a strategy role, has written a long case recommendation in which several growth scenarios depend on each other. He wants every step of the reasoning examined, and his usual workaround is to ask for review after review.

For thorough feedback on a complex recommendation, he can let Claude think longer by adjusting Claude's thinking settings. The order matters: the adjustment comes before asking for the review. The result is deeper analysis of his logic and more nuanced suggestions.

Samuel changes the thinking settings first. Then he pastes his recommendation into Claude and asks whether the logic is sound, which assumptions he hasn't tested, and what would make the recommendation stronger.